**`resumption` and `server_timeout_minutes` in the Anthropic SDK for Rust**

`resumption` and `server_timeout_minutes` arrived in version 0.5.0 of the Anthropic SDK for Rust, released on 2026-12-22. Enabling `resumption` lets a caller continue a response that stopped at a limit, and it requires sending the `resumption-2026-10-08` beta with the request. `server_timeout_minutes` has a separate job: it sets how long the server works on a request.